A sales trainer's meetings are mostly presentation slides that sit still for minutes at a time, and the contractor building her archive tool wants snapshots of them. He finds the answer in the partner-built Zoom plugin from Anthropic's knowledge-work-plugins repository, whose example complete RTMS configuration handles screen share in the `deskshare` block of `mediaParams`:

```javascript
deskshare: {
  codec: 5,         // JPG
  resolution: 2,    // HD
  fps: 1
}
```

Codec 5 is JPG, which the plugin notes is good for static slides. Resolution 2 is HD, and `fps: 1` requests one frame per second. The plugin lists 1-5 fps for static screen share content and 15-30 fps for animations, so a slide deck fits the low end. The captured frames arrive on the `sharescreen` event, which is different from the regular `video` event.